Logs from an audiobook-recommendation service show something odd. A listener's record was removed from Claude Platform at noon, yet recommendation requests tagged with the old ID kept working at 12:05. A little later they began to fail.

This is how a deleted user profile behaves. A user profile is the per-customer record whose `uprof_` ID is attached to Claude API inference requests. After `DELETE /v1/user_profiles/{id}`, the user profile endpoints answer `404` for that ID. Inference requests carrying it can go on succeeding for up to about 10 minutes. Past that window, platforms that check the ID on every request reject those requests with a `400`.

A successful inference call shortly after a delete therefore doesn't show that the delete failed. The actual bug is the stale ID: the service has to stop sending it, and that holds on every platform.